**A vendor gave us the address of their hosted MCP server. What's the least-plumbing way to let Claude call its tools?**

Use the MCP connector. This Claude Platform feature connects Claude to remote MCP servers so that it can call the tools those servers offer, and it removes the need to run your own MCP client. Your vendor's hosted server is the remote kind that the connector is built for. Compare that with custom tools, where Claude asks for a call and your own code has to run the tool and return the result. When the tools already sit on a remote MCP server, the connector is the feature that fits.